The first lawyer at a young furniture startup has no written contract positions yet, and she wonders what a review of a supplier agreement could even look for without them. The vendor-agreement-review skill in Anthropic's commercial-legal plugin (repository anthropics/claude-for-legal) covers this in its provisional mode, which runs when the practice profile isn't set up and the user says "provisional." With no playbook of configured positions to match against, the skill tells Claude to flag common vendor-contract risks from first principles. It names four examples: unlimited liability, no data-breach carveout, uncapped indemnity and auto-renewal without notice. The list ends with "etc.", so these four are illustrations and other common risks may be flagged too. Findings from such a run are tagged `[PROVISIONAL]`, since they rest on generic defaults.